**How does a Claude Platform on AWS call say which workspace it belongs to?**

Every inference request and every resource request sent to Claude Platform on AWS is aimed at one workspace, and the caller names that workspace in a request header. The value to send is the workspace's ID, which you can recognize by its shape: `wrkspc_` plus an alphanumeric string. The header that holds it is `anthropic-workspace-id`. For a workspace with the ID `wrkspc_01AbCdEf23GhIj`, the header line reads:

```text
anthropic-workspace-id: wrkspc_01AbCdEf23GhIj
```